**Q: Before I wire Claude tracing into our observability tool, how much attribute mapping will I have to write? And will it differ if our services use different Claude SDKs?**

Possibly none. Spans from the Claude SDK and spans from the Claude API both follow the OpenTelemetry GenAI semantic conventions, the naming scheme behind the `gen_ai.*` attributes. If your backend understands those attributes, it renders models, token counts and messages with no custom mapping.

Mixing SDKs doesn't add work either, because span names and attributes are identical across the official Claude SDKs. The caveat is stability over time: as of October 13, 2026, both SDK and API tracing were in beta, and names and attributes can change between versions.